`Your worktree <path> no longer exists` is the message Claude Code shows on an interactive resume when the session's git worktree directory, the isolated checkout it had been editing, was removed. The session still resumes. It continues in the current directory without isolation, and Claude Code clears the worktree binding, the session's link to that worktree. You don't need to take any action. With transcript writes suppressed, the message says instead that the binding could not be cleared.